A sales development rep has an hour for calls and wants the most promising accounts at the top of his list, with a warning about any that have gone stale. The Common Room plugin's prospect skill tells Claude to sort results by signal strength or fit score where available, not alphabetically.

Claude is to show only what the query returned and put "—" in missing fields, so a blank revenue figure stays blank. It also flags any result where data is thin or the most recent signal is older than 90 days. For accounts already in Common Room, the `Organization` results table has these columns:

| Company | Industry | Size | Top Signal | Signal Date | Score | CRM Stage |
|---|---|---|---|---|---|---|